# Briefing: the List User Activity endpoint

List User Activity is an endpoint in Anthropic's beta organization analytics API. Its reference page on platform.claude.com is titled "Users" and sits under the beta, organization and analytics parts of the API documentation, at `https://platform.claude.com/docs/en/api/beta/organization/analytics/users`.

**The call.** The HTTP method is GET, the method used for reading data, and the path is as follows:

```
GET /v1/organizations/analytics/users
```

**What comes back.** Anthropic describes the endpoint in one sentence: "Get per-user activity for a given day, with cursor-based pagination." That sentence fixes three properties.

1. The unit of reporting is the user. Activity is broken out per user, which matches the final `users` segment of the path.
2. The time frame is a given day. A request concerns the activity of one day.
3. The results are paginated with a cursor. Pagination means that a list is delivered in portions, called pages, and a cursor is a marker of position in the list from which the next portion continues.

**Status.** List User Activity is documented among the beta endpoints. The word "beta" appears in the address of the documentation page, while the request path itself begins with `/v1/organizations` and continues with `/analytics/users`.